A senior partner supervising a new advisor reads a prep document that mentions an alternative fund for a client's account. Before it goes any further, she asks whose suggestion this is: the software vendor's or the AI's.

When the idea came from a connected platform, the platform-analytics rules in Anthropic's Claude for Financial Advisors plugin settle the wording. A model or fund idea that the platform surfaces is the platform's option. Claude is told to present it as something the platform is offering, attributed to the platform, and never as its own recommendation. The document should therefore credit the platform for the fund idea. This fits how the plugin divides the work: Claude gathers, organizes, summarizes, compares and presents information, and the advisor makes the recommendation.